**Q: I care a lot about keeping a consistent look across a project. Am I right that the WeWeb plugin for Claude covers design-system work like tokens, themes and icons?**

Yes. The Claude marketplace listing for WeWeb, a plugin for building WeWeb projects using Claude, names several styling and design tools. For classes there are `createClass` and `createDesignSystemClass`. Design system tokens are covered by `createDesignSystemTokens`, and the default theme by `changeDefaultTheme`. Two tools concern icons: `activateIconSet`, which by its name activates a set of icons, and `checkIconNames`, which by its name checks icon names. All six appear in the plugin's list of tools next to those for pages, tables and workflows.